Seeing a version that starts with zero worries a developer at a public library's catalog service. The Claude connection is supposed to be on release 3.0.0, yet one container is listed as `v0.4.9`, which looks like a leftover. It is the expected version. Each component of the MCP tunnel stack in Claude Enterprise is versioned separately, and the release takes its number from the Helm chart. Release 3.0.0, published December 15, 2026, shipped this tunnel client image:

```text
Name:    tunnel-client
Version: v0.4.9
Digest:  sha256:c2c8d7e0b49f5cd892d76e9912d87a7c543d929425637d7d2fa7a57d1444f94b
```

The developer can compare the `sha256:` digest, the string that identifies the image, with the one in use. On Docker Compose it appears among the image digests in the deployment directory's `.env` file. Anthropic supports the images of chart 3.0.0 and later releases.